# Scheduled report and audit compared in the ip-legal portfolio skill

The ip-legal plugin in Anthropic's claude-for-legal repository offers two views of an IP portfolio through its `/ip-legal:portfolio` skill. One is the deadline report (Mode 2), which the plugin's `ip-renewal-watcher` agent posts. The other is the audit (Mode 5).

| | Report posted by `ip-renewal-watcher` | Audit |
|---|---|---|
| How it starts | The agent runs the skill on a schedule, weekly by default | `/ip-legal:portfolio --audit` |
| Scope | Deadlines grouped by urgency | A broader health check beyond this month's deadlines |
| Title | IP PORTFOLIO DEADLINE REPORT | IP PORTFOLIO AUDIT |
| Ending | A summary and a verification caveat | Recommended actions in priority order |

The agent sends its report to the channel named in CLAUDE.md → Renewal alerts. When 🔴 items appear, meaning assets in grace or lapsed, it posts them at once instead of waiting for the schedule.

Six areas make up the audit: deadline hygiene, registration gaps, use in commerce for trademarks, ownership hygiene, expiration horizon and unwatched assets. Some of these cover matters beyond renewal dates:

- Trademark applications that remain `pending` more than 18 months after filing are flagged for a status check at the office, because a response to an action may be needed.
- Patents that remain `pending` more than 4 years after filing are flagged for a prosecution check.
- Patents expiring within 24 months are listed even without a maintenance deadline, as the date may matter for product planning, continuation strategy or a licensing window.
- Registered marks absent from the watch list in CLAUDE.md → Brand protection are reported as a gap, and the attorney decides whether to add them.